Keeping a tutorial library current is tedious when every screen recording has to be written up by hand. Tim B., Principal AI Technical Specialist at HubSpot, solved this for the AI enablement hub he built in Claude Cowork for HubSpot's blog team. His steps are to record a Loom and paste its transcript, after which a skill he built converts the transcript into a formatted walkthrough and links the video automatically. All of his reference context lived in a local folder that Cowork could reach directly, so he had no upload loops and did not have to re-establish context. He said updates to the hub now take as long as it takes to record a Loom.